During code review at an accounting software firm, Dana notices that a colleague labelled a new server function simply `calculate`. The same server may soon gain other functions that also calculate things, and she wants a rule to point to.

In the Model Context Protocol (MCP), the label in question is the tool's `name` field. It is the tool's unique identifier within the server's namespace, and it serves as the primary key for tool execution: a client's `tools/call` request identifies the tool to run by this value. The name should follow a clear naming pattern, such as `calculator_arithmetic` rather than just `calculate`.

```json
{
  "name": "calculator_arithmetic",
  "title": "Calculator"
}
```

This fragment shows two fields of the renamed tool definition. The short, friendly wording moves to `title`, the human-readable display name that clients can show to users.